Playground, like everything else in the Claude Console, is excluded from legacy zero data retention (Legacy ZDR), the arrangement under which Anthropic does not store prompts or responses at rest after the API response, except to comply with law or combat misuse. The exclusion applies to any usage in the Console. Claude for Excel appears on the same list of exclusions, as a product that is not currently ZDR-eligible.